On his first week as a marketing intern at a language school, Kofi is told to help with the school's ChatGPT ads using a plugin already added to Claude. He doesn't know which account to pick, what tasks are available or how to handle the files he has been given.

The plugin is OpenAI Ads by Markifact, and it includes a skill for someone in his position, called `getting-started`. The skill teaches how to use the Markifact plugin to discover and run marketing operations, how to select connections and accounts, and how to work with files. Those topics line up with Kofi's three questions.

Its description says to use it "for onboarding or guidance on the plugin's workflow." The ad work itself, such as reports and campaign changes, falls to the plugin's other skill, `openai-ads`.